**`client.beta.memoryStores.delete()` in TypeScript**

`client.beta.memoryStores.delete()` is the TypeScript SDK method that deletes a Claude Managed Agents memory store (beta). Python's counterpart is `client.beta.memory_stores.delete()`, and both map to this endpoint:

```
DELETE /v1/memory_stores/{memory_store_id}
```

The deletion is permanent and reaches everything inside. Each memory in the store is removed, and so is each memory version, the immutable snapshot recorded whenever a memory changed.